/call Me is a plugin listed in the Claude marketplace. It gives Claude a way to reach the user by phone, either with a call or with a text message, at the moments when Claude needs them. Both iPhone and Android phones are supported. The exchange runs in both directions: whatever the user says during a call or types in a reply is returned to the Claude session. The plugin depends on the /call-me app, which is required for it to work.